New to a company that makes recipe-scaling software for caterers, Dayo is told to try a few prompts against Claude from his laptop. He has the command-line tool installed but no secret to paste anywhere, and he wants to get going with the account he already uses in Claude Console.

The `ant` CLI, the command-line tool for the Claude API, has a sign-in command for this:

```bash
ant auth login
```

Running it opens his browser. The first time he signs in, he makes up to two choices. If he belongs to more than one organization, he selects an organization. Then he selects a workspace. Dayo is a member of only his employer's organization, so he goes on to pick the workspace. This CLI sign-in is the method recommended for local development, which matches what he is doing.